`graphql-queries.md` is an example file in the `rest-api` skill of the Zoom plugin, a Claude plugin for planning, building, and debugging Zoom integrations. It sits in the partner-built section of the anthropics/knowledge-work-plugins GitHub repository, at this path:

```
partner-built/zoom-plugin/skills/rest-api/examples/graphql-queries.md
```

Titled "GraphQL Queries (Zoom)", the file is meant for use when a forum question is really about "how do I fetch X without calling 10 REST endpoints". It offers practical guidance on Zoom GraphQL and lists pitfalls seen in forum threads.